A music theory app has hundreds of short lessons on harmony, and its two developers disagree about how to hand them to Claude. One wants to attach the lessons next to the student's question. The other wants Claude to call a lookup tool.

Both designs use the same object, the `search_result` content block, which wraps text with a `source` and a `title` for attribution. Two APIs on Claude Platform support it, and they differ in placement. The Messages API takes the blocks in tool results and directly in user messages, so either design works there. Managed Agents takes them only in tool results, which leaves just the lookup design.

The output differs as well. With citations enabled, Messages API responses attach citations to the text blocks that draw on the lessons, on all models. In Managed Agents, `agent.message` events don't include citations.